Is the cost-quality tradeoff of a Claude API conversation fixed from the first turn? It is not. The setting behind that tradeoff is the effort parameter, which has several levels, and the API offers two ways to change it mid-conversation. For those two methods, the levels themselves and the interaction between effort and thinking, the place to look is `https://platform.claude.com/docs/en/build-with-claude/effort.md`.